Grace, a DevOps lead, once set a cap on how many steps Claude could take unattended and then forgot about it. Now a long dependency upgrade stops before finishing and shows "Reached the turn limit".

She is working in Claude Code Projects (public beta), where each task runs as a thread, a session Claude starts and tracks from the project conversation. The message means the thread hit the ceiling on agentic turns that the `CLAUDE_CODE_MAX_TURNS` variable sets.

To keep the upgrade moving right now, Grace sends another message and the thread continues. If the cap is too tight for this kind of work, she finds where `CLAUDE_CODE_MAX_TURNS` is set and either raises its value or removes the variable there.